# Keeping official MCP SDKs current with the specification

The official SDKs for the Model Context Protocol (MCP) are meant to stay consistent, conformant, and up to date with the specification, and a working group has that as its focus. To reach its Discord channel, look for `#general-sdk-dev`. Led by Felix Weinberger, the group is simply called the SDK working group.